**Q: Our identity provider hosts many tenants. My MCP server is only for our own team, but tokens from other tenants come from the same provider. Should I let them through?**

Reject them. A protected Model Context Protocol (MCP) server should accept only one issuer, the authorization server identity that appears in a token's `iss` claim. Tokens from other issuers or other tenants should be refused, even when the same provider is behind them.

The exception is a server that is meant to be multi-tenant. Yours serves a single team, so the exception doesn't apply: configure your own issuer and turn away tokens from every other issuer or tenant.